A flagged message, returned by the Safety Cases API, is the single exception to one of the exclusions in Anthropic's Compliance API. The exclusion covers prompt text and model responses from two places: Claude Console, and Claude API workloads that authenticate with an API key. Apart from a flagged message, the Compliance API includes neither the prompts sent nor the responses received in either setting.